Traffic in self-hosted Claude Managed Agents centers on the server. Within your network, Managed Agents API requests arrive from applications, polls arrive from workers (the programs that run tools) looking for work, and data flows on to the database. Model calls leave the server for the configured inference provider, the Claude API unless you set another. The servers, of which there can be one or several, together with their database and your sandboxes, form what is called a deployment.